**My company is on invoiced billing with Anthropic. Must we buy credits before a vendor's app can charge us?**

Invoicing covers it. Under Linked billing (beta), what can pay depends on the organization being billed. When another company's app bills you, that's your own Claude organization; when your app bills a customer, it's the customer's. A billed organization that has invoiced billing is invoiced for these requests. Credit bought in the Claude Console for the billed organization can also pay for them. Not every credit counts, though: some promotional credits from Anthropic can't pay for requests that an app bills this way.